When the beta Anthropic Terraform provider ignores a fresh terminal login, look at the shell's environment. An exported `ANTHROPIC_API_KEY` takes precedence over a login, and so does `ANTHROPIC_AUTH_TOKEN`. Clearing whichever one is set, for example with `unset ANTHROPIC_API_KEY`, removes the override. The login the provider is meant to use is the profile, a named configuration file, written by the `ant` CLI command `ant auth login`.